**Knowing when automation changes something important**

Martin is an owner of a construction company's Claude Desktop organization. His team wants a pipeline to update the settings, and he has two questions: whether employees' apps need an extra step to receive scripted changes, and how he would hear about a significant one.

Writes through the Admin API's `desktop_config` endpoint reach users the usual way. Their apps pick up the change just as they do a change saved in the Enterprise Admin Console.

Owners also receive an email alert when a write changes any of these:

- where users' apps connect or sign in
- what can run on their devices
- the `status`, which is `active` or `disabled`

The alert names the Admin API key by its ID, which has the form `apikey_…`. If Martin's team notes which ID belongs to which job, he can tell from the email which one made the write.